# Walkthrough: a shared CA, a new install, and Argo CD older than 3.1

A platform team already runs one tunnel stack for a Claude Enterprise MCP tunnel and adds another install in a second cluster. Both clusters share a certificate authority (CA) under the **Your own CA** option, which means the team created the CA and its key sits in the deployment. Their Argo CD predates 3.1.

**Mirror the chart.** On these versions the source has a `chart` field and accepts a version, never a digest. The team copies the chart that they verified to their own registry, which has immutable tags, and sets that exact version.

**Create the CA's Secret by hand.** It stays outside the Application's manifests, where a prune can't reach it.

```bash
kubectl -n mcp-tunnel create secret generic tunnel-ca \
  --from-file=ca.crt --from-file=ca.key
```

The namespace here is the one named after the install.

**Make a separate Application.** Repointing the first stack's Application would replace the stack that is already running. The new Application takes the install's name and targets the namespace bearing that name.

**Sync with setup enabled.** Values belong under `helm.valuesObject` inside `source`. The values copied from the first cluster contain `setup.skip: true`, so the team flips it for the initial sync:

```yaml
helm:
  valuesObject:
    certificates:
      caSecret: tunnel-ca
    setup:
      skip: false
    # the remaining values go here
```

**Sync again with setup skipped.** Once the first sync finishes, they set `setup.skip: true` and sync a second time. If they omitted this, a later run of the setup component on Argo CD could hand the running pods a certificate that the tunnel doesn't trust. They continue when the pods are Ready.